**My audit script reads a session's events list after the fact and never connects to the live stream. Will the cost snapshots be in there, even for sessions that stopped normally?**

Yes. In Claude Managed Agents (beta), the `session.usage` event, a snapshot of the session's cumulative usage and tracked list cost, appears in both the events list and the session stream. A session emits one immediately before it goes idle, whatever the stop reason, so ordinary stops get a snapshot too. For a session that ran into its spend cap, find the `session.status_idle` event whose `stop_reason` is `budget_reached`. The event directly before it is always the `session.usage` snapshot.